The head of operations at a small in-house legal department had tried AI tools before and given up during setup, and her lawyers still passed work to sales and finance through long email chains. On October 28, 2026, Anthropic introduced something aimed at both complaints: ready-to-use artifacts for legal work in Claude for Legal. Artifacts are interactive tools that teams use and share inside Claude. Legal professionals can adapt these ones with their own data and connectors and share them with colleagues across the business. Anthropic explained the release by pointing to feedback. Since it launched Claude for Legal in May, it said, the requests it heard most often from legal teams were for simpler setup and for easier ways to work with colleagues.